The Google Drive connector lets Claude change a user's Drive as well as read it. Claude can upload any file type, with optional auto-convert to Google formats, and it can create folders. It can share, move, and trash files, asking for approval before each of those actions by default outside Auto mode. It can also save Claude-generated files directly to Drive, which requires code execution and file creation to be enabled.